The meeting-prep routine in a Claude Tag direct message (DM) is a standing instruction, sent once, that has Claude post a prep note each morning for every meeting on the user's calendar that day. Claude builds each note from the calendar event, the user's email and Slack threads with the attendees, and the user's documents. The user can ask for whatever they want to know before a meeting.